# Troubleshooting: a vault secret isn't substituted into an agent's request

**Applies to:** `environment_variable` vault credentials in Claude Managed Agents (beta, Claude API). This kind of credential stores a secret that is substituted for a placeholder in the agent's outbound requests.

**Symptom:** Calls to `api.example.com` get the secret, but calls to `example.com` don't.

**Start from the returned `auth` object.** It shows `type`, `secret_name` (the environment variable's name), `networking` and `injection_location`. You can't inspect the secret there, since its value is never returned.

```json
{
  "type": "environment_variable",
  "secret_name": "EXAMPLE_API_KEY",
  "networking": {"type": "limited", "allowed_hosts": ["*.example.com"]},
  "injection_location": {"body": false, "header": true}
}
```

**Check 1: the networking mode.** With `"limited"`, only requests to hosts in `allowed_hosts` receive the secret. With `"unrestricted"`, substitution happens on every host that the network policy of the session's Environment permits egress to.

**Check 2: the host match.** This is the cause in the case above. The wildcard `*.example.com` covers any subdomain of `example.com` and excludes `example.com` itself. A plain entry must equal the request host exactly. To reach both the bare domain and its subdomains, the list needs two entries: `["example.com", "*.example.com"]`.

**Check 3: the placeholder's position.** `injection_location` has two booleans. `header` reports whether the placeholder is replaced in request header values, and `body` reports whether it is replaced in the request body. In the object above `body` is `false`, so a placeholder in the request body is not substituted even when the host matches.